A cloud engineer supporting a food-delivery app gets a ticket: prepare an AWS role so that a menu-checking agent can start by itself every morning. She needs to know who may assume the role and what it must be allowed to do.

On Claude Platform on AWS, each run of a scheduled deployment in Claude Managed Agents (beta) creates its session as an IAM role named in the agent's `execution_identity` field. The role needs two things.

- **Trust policy:** it allows the `aws-external-anthropic.amazonaws.com` service principal to call `sts:AssumeRole` and `sts:SetSourceIdentity`.
- **Role permissions:** they allow `aws-external-anthropic:CreateSession`, `sts:GetWebIdentityToken`, and `sts:TagGetWebIdentityToken`.

The trust policy covers assuming the role, while the permissions cover what the role does, including creating the session. With both written, she hands the role's ARN to the developer, who sets it when creating the agent.